Hannah keeps the books for three cafés on Gusto. One clocks in through Gusto itself, one uses an outside time-tracking app, and one keeps hours on a spreadsheet. She wonders how Claude tells them apart.

The payroll-prep skill in Anthropic's small-business plugin has Claude call `list_time_records` for the pay period and read its `source` field before anything else. That field takes three values:

- `native` returns shifts with clock-in, clock-out and breaks.
- `third_party` returns timesheets from the company's time-tracking partner.
- `none` means Gusto holds no hours for the company, so an uploaded spreadsheet supplies them.

For the café on the outside app, `get_time_sheet` gives the per-day line items for any one of those timesheets. It refuses native shift ids, so it is no use for the café that clocks in through Gusto.